**Q: I searched our Claude Compliance API export for "memory" to find out who toggled the organization's memory setting and got nothing. Is that change just not logged?**

It is logged, but under a name that doesn't contain the word "memory". The update type is `enabled_saffron`. In the activity feed from `GET /v1/compliance/activities`, look at activities of type `claude_organization_settings_updated` and check their `updates` array for an entry like this:

```json
{"type": "enabled_saffron", "current_value": true, "previous_value": false}
```

`current_value` is the organization's memory setting after the change, and `previous_value` is what it was before. Each is an optional boolean that can be null. The activity's `actor` field identifies who performed the update.